**I'm new to Anthropic's Python SDK and want a script that lists everyone in our organization, then looks up and edits one person. Where do those calls live?**

They are all on `client.organization.users`. Calling `list(**params)` sends GET /v1/organizations/users and gives you a `SyncPage[OrganizationUser]`. For one person, pass the user ID: `retrieve(user_id)` sends GET /v1/organizations/users/{user_id}, while `update(user_id, **params)` sends a POST to that same path. Each of those two returns an `OrganizationUser`.

```python
# client is an Anthropic Python SDK client; params holds the request parameters
users = client.organization.users.list()
user = client.organization.users.retrieve(user_id)
updated = client.organization.users.update(user_id, **params)
```

Note that the update travels as a POST rather than a PUT or PATCH.